**Q: What goes in the database row if a user pauses report generation on Friday and returns some time later?**

For Resumable Messages on the Claude API (beta header `resumption-2026-10-08`), which continue a paused assistant turn in a later request, store these items:

- the request
- the complete blocks of the turn so far
- the latest `container` ID, if a response returned one
- the last resumption token
- any incomplete text

Timing matters in your case, because the token expires after 24 hours. A user who comes back on Monday will find Friday's token expired. Keeping the incomplete text covers situations like that one, where the turn has to be continued without a token.